**The training page opens but the video doesn't**

A learning coordinator reports that the staff training site opens for Claude, yet the video player in each lesson is missing. Samir, the administrator, had allowed only the training site's own address.

The cause is the `block` value of `builtinBrowserDefaultDomainPolicy` in the built-in browser of Claude Desktop on third-party (3P). Under `block`, Claude can open only the entries in `builtinBrowserAllowedDomains`, and a frame loads only from a site that the policy allows. The player is embedded in a frame from another host, so Samir adds that host:

```json
{
  "builtinBrowserDefaultDomainPolicy": "block",
  "builtinBrowserAllowedDomains": ["training.example.com", "video.example.net"]
}
```

Any site that an allowed site embeds in a frame needs the same treatment. An embedded sign-in form is another example, so Samir checks the login pages of his allowed sites as well.